"What's nearby for dinner?" is a question whose answer depends on where the person is standing. On iOS, Claude handles it by requesting permission to see the device's location, unless permission was given earlier, and then recommending places that fit. The user can view those places on a map and get navigation directions. Behind this behavior is the Claude iOS app's location tool, which is currently unavailable to anyone on a Team or Enterprise plan.